Being on Claude Enterprise doesn't settle whether an organization can tag claude.ai projects from code, because the beta Admin API for project tags is open only to eligible organizations. A project tag is a category and value on a project, for example `team` set to `research`, that reports use to total spend. To learn whether yours qualifies, open https://support.claude.com/en/articles/18251257-track-spend-by-cost-code-with-project-tags, a Claude Help Center article titled "Track spend by cost code with project tags".